Twenty-eight days is the longest a summary lasts before expiring in an Amazon S3 bucket used as customer-owned storage for Enterprise Frontier Safeguards (EFS, in beta). The 28-day limit takes effect whenever it is sooner than the expiry period chosen for Safety Case files and team responses. Raising that period, which the setup file calls `ReviewExpiryDays` in CloudFormation and `review_expiry_days` in Terraform, doesn't extend a summary past 28 days.